A mobile developer at a ticketing company tries to switch off the assistant's reasoning step entirely, yet the model keeps thinking. In Anthropic's commerce-agents repository, setting `thinking_effort` to `None` turns thinking off, and a model older than 4.6 needs that setting. The 5.5 models, such as the shopping default `claude-sonnet-5-5`, always think, so for them `None` means running at `low` instead. He also needs to know where the effort travels on each path. The Agent SDK runtimes pass it as `options.effort`. The manifests carry it as `model.effort`, because a bare model id with no effort attached runs at the platform's default effort.